Recommendations to retail customers made in a broker-dealer capacity carry four obligations: Disclosure, Care, Conflict of Interest and Compliance. Delivery of Form CRS is checked alongside them. The check covers broker-dealer activity, including by dual registrants, which are registered both as investment advisers and as broker-dealers. That is how the July 2026 compliance checklist in Anthropic's Claude for Financial Advisors plugin summarizes Reg BI.